Recipe costing at a meal-kit company runs on an internal machine whose name resolves into `172.16.0.0/12`. The platform team owns that name's DNS records and wants an agent to use the costing tools.

Self-hosted Claude Managed Agents can reach this Model Context Protocol (MCP) server, but by default it connects to allowed hostnames only at public addresses. To permit the private address, the team writes the same name in both lists under `mcp:` in the settings file:

```yaml
mcp:
  allowed_hostnames:
    - mcp.internal.example.com
  private_hostnames:
    - mcp.internal.example.com
```

Then they apply the change. This approach suits names resolving into `10.0.0.0/8`, `172.16.0.0/12`, or `192.168.0.0/16`, and the private entry has no port.

Ownership of DNS matters here. Anyone who controls those records can point the self-hosted server at other private addresses in the network, so a name whose records someone else controls should not be listed as private.